A quality engineer helping review a new job reads a tidy overview saying the first part came with a drawing. He cannot see where any tolerance was found, and he wants to verify them himself.

The customer-inquiry-intake skill in Claude for Manufacturing requires the intake form itself to be printed after the summary, not in place of it. It appears as a field table with columns for field, value, source and reading basis, not as a YAML block. Real field names are shown, such as `geometry_path: C2` (C2 is the drawing path), and each tolerance appears with its `reading_basis` and `source_ref`.

A summary that says "line 1 is C2" is not the form. The skill's reason is that `quote-build` and the estimator check the fields, and "a field nobody printed is a field nobody checked."